An on-call rota at a food-delivery company lists five engineers who look after the link between Claude agents and a private kitchen-orders MCP server. The lead wants to know who on that list can replace the link's token or add a certificate at 3 a.m., and who can only look.

For MCP tunnels on Claude Platform, a research preview that routes traffic to MCP servers in a private network, the answer depends on the organization role. The admin role is required to create and archive tunnels, rotate the tunnel token, and manage certificates in the Claude Console. Someone with the developer role can view the **MCP tunnels** page and tunnel details but cannot change them.

Engineers with the developer role can inspect the tunnel during an incident. Any rotation, certificate change or archiving in the Console has to go to an admin, so each shift needs one within reach.